Inference hooks put an organization's own service in the path of its governed requests. Anthropic sends that service, called the AI security server, a signed HTTPS `POST` containing the conversation transcript. The server's job is to reply with a verdict, either allow or deny. The exchange repeats for each governed request. Access is restricted to one kind of customer: an organization must be on Claude Enterprise to use the feature.